**Sending IM messages with Zoom's API**

To send IM messages through the Zoom Team Chat API, make a POST request to `/im/users/me/chat/messages`, relative to the base URL `https://api.zoom.us/v2`. The path starts with `/im` and contains the fixed segment `me`. Zoom's operation ID for it is `sendimmessages`, and it is the single operation of the IM Chat tag in the `team-chat.md` inventory of the Zoom plugin, found in the anthropics/knowledge-work-plugins repository.